**How to close a matter with `/matter-close` in the litigation-legal plugin**

The matter-close skill belongs to the litigation-legal plugin in Anthropic's claude-for-legal GitHub repository. It records a matter's outcome, final exposure and lessons, and moves the matter out of the active portfolio while preserving the record.

1. **Supply the slug.** The slug is the matter's identifier, and it is the skill's required input.

2. **Expect three files to be loaded.** All sit under `~/.claude/plugins/config/claude-for-legal/litigation-legal/matters/`. The skill looks up the matter's row in `_log.yaml`, consults `[slug]/matter.md` for intake context, and treats `[slug]/history.md` as the place to append the final entry.

3. **Pass the conflicts gate.** The skill instructs Claude to look for the slug in `_log.yaml` before closing, and this check cannot be bypassed. When the slug is missing, Claude is told to refuse: either the slug is wrong or the matter never went through `/litigation-legal:matter-intake`. Check the slug first, since a matter that was never intaken has no row to update and no file structure to close.

4. **Give the real end date.** The resolution date is the day the matter actually ended, for example when the settlement was executed, the order issued or the dismissal filed.

5. **Answer the role check.** The skill treats closing as the consequential act and has Claude read `## Who's using this` in the plugin's `CLAUDE.md` first. A user whose role is Non-lawyer is warned that closing ends active tracking, may affect any associated legal hold, and establishes the final record the company relies on, and is asked whether an attorney has reviewed it. A hold is released separately with `/legal-hold --release` if appropriate.

6. **Say yes explicitly.** Without an explicit yes, the skill does not allow the close fields or the close entry to be written.